Claude for Microsoft 365, the Office add-in that opens Claude in Excel, Word, and PowerPoint, is deployed in Claude for Government by a Microsoft 365 administrator. The administrator uploads the add-in's manifest, the small XML file that tells Office where to load the add-in from, in the Microsoft 365 admin center and assigns it to users. This self-deployment is needed because Microsoft 365 Government tenants can't use the public add-in store. The add-in is in early access in Claude for Government.